**I'm new to the Zoom Meeting SDK, and my Mac app errors out whenever it tries to get into a meeting. I assumed I should look at the signature and the meeting details first. Is that a sensible place to begin?**

Yes. For join or start flow errors on macOS, the troubleshooting guide in the Zoom plugin (a partner-built Claude plugin in the `anthropics/knowledge-work-plugins` repository) lists those same checks. Validate two properties of the signature: its freshness and its role. Also confirm the mapping of the meeting identifier and passcode. If the failure is on the start path, the guide adds another item, which is validating the host token, called `ZAK`.